**Same API key on Google Cloud for action links?**

*I assumed my `ANTHROPIC_API_KEY` goes in the Authorization header everywhere. Is that also how a Create Action URL request on Google Cloud, Anthropic managed, authenticates?*

No, the Google Cloud (Anthropic managed) request uses an access token printed by `gcloud`. Create Action URL is the beta user profiles endpoint that makes a Verification Portal link for a profile's end customer, and both forms of the call send an `Authorization: Bearer` header. The credential inside it differs.

At `claude.googleapis.com` (Google Cloud, Anthropic managed):

```bash
-H "Authorization: Bearer $(gcloud auth application-default print-access-token)"
```

At `api.anthropic.com` (the direct Claude API):

```bash
-H "Authorization: Bearer $ANTHROPIC_API_KEY"
```

When you move a curl command between the two, swap this header along with the URL. The body `{"action": {"type": "enroll_end_user"}}` is identical in both.